**Watching memory, CPU and processes while a slash command runs**

Memory usage, CPU usage and process count can be observed live while a Claude Code slash command executes. Start Claude Code with `claude --debug` in one terminal, open another beside it for the monitor below, and then run the slash command you want to measure.

```bash
watch -n 1 'ps aux | grep claude'
```

The method is given under resource usage testing in `testing-strategies.md`, a reference in the plugin-dev plugin's command-development skill in the GitHub repository anthropics/claude-plugins-official.